**Q: I assumed a compaction summary is locked to the model, system prompt and tools that produced it, since it's signed. Will the API reject it if I change those?**

It won't. A `compaction` block from Claude API on-demand compaction is accepted on any model that supports the `compact-2026-09-04` beta, and with any later `system` or `tools`.

The thing at risk is the thinking in the kept turns, the ones you appended after sending the compaction request and retained behind the block. Changing `system` or `tools` can invalidate that thinking, and it has no other effect. Acceptance of the block and verification of the kept thinking are separate questions.